**How Webflow MCP takes instructions**

Webflow MCP, which connects Claude directly to the Webflow website platform, works from plain-language requests. A user describes the change they want, and the agent makes that change in the user's actual Webflow site. According to the Webflow listing on the Claude marketplace, the agent works from the design system, content and data that the site already contains.